Kwame is the Owner of his nonprofit's Claude Team plan. He intends to stop a connected service from showing its clickable screens in staff conversations, but the connector has many tools and he doesn't want to guess which ones are responsible.

Those screens come from an interactive connector, which displays a service's app inside a Claude chat. Before blocking anything for a Team or Enterprise organization, an Owner should look up the relevant tools in their own connectors list. Kwame opens https://claude.ai/customize/connectors/yours, selects the connector, and notes the tools under **Interactive tools**.

With those names written down, he goes to **Organization settings > Connectors**, selects the same connector, and sets each noted tool to **Blocked**. The block reaches everyone in the organization who uses the connector, and members can't override it.